A request that allows only 10 output tokens for "Explain quantum physics" leaves little room for an answer. When output runs into the cap set in the request, the Claude Messages API reports `stop_reason: "max_tokens"`, which this Python SDK code detects:

```python
client = anthropic.Anthropic()

response = client.messages.create(
    model="claude-opus-5-6",
    max_tokens=10,
    messages=[{"role": "user", "content": "Explain quantum physics"}],
)
if response.stop_reason == "max_tokens":
    print("Response was cut off at token limit")
```

Raise the limit or continue the response. With Resumable Messages (beta) enabled, use their handling steps instead.